**One async call is still in flight and an error's fix says to make it an ordinary call. Where do I start?**

End the call first, either by waiting for its final result or by ending it yourself. An ordinary call in the Claude Messages API has one final result, so next find the call's first result in `messages` and replace it with a final result that holds the output Claude should keep. Leave out any wording that says the call is running. The call's late results, the ones that followed its first result, are then removed from `messages`.

When the fix names a single call, convert only that call. These edits invalidate the prompt cache from the first edited message on, and they can fail the prefix check if responses have thinking blocks.